**Is there a parent or previous-ID field that ties an upgraded project back to its original in Claude Enterprise analytics?**

No field links them. Upgrading a classic project (one that bundles chats) archives it and creates a project in the new projects experience, which gets its own ID starting with `chan_`. The chats stay in the classic project.

The Claude Enterprise Analytics API can then show the upgraded project under two IDs: the classic one at `/v1/organizations/analytics/apps/chat/projects` and the `chan_` one at `/v1/organizations/analytics/projects`. If you add up rows from both endpoints to count projects, that project can be counted twice, and the responses give you no key to join the rows on.